A finance department that wants to pay for the Claude Team plan by ACH bank transfer will find that this option isn't available at this time, and neither is any other non-card form of payment. Paying for a Team subscription requires a card, which can be a credit card, a debit card, or a prepaid card. An organization that normally settles its bills by bank transfer therefore needs one of those three card types for its Team plan.